A video-captioning service uses Claude through Amazon Bedrock. One engineer keeps a separate pile of scripts for terminal experiments there, having assumed that Anthropic's command-line tool couldn't be pointed at Bedrock.

From version 2.15.0, the Anthropic CLI (`ant`) can select Amazon Bedrock. Naming a region is what triggers the choice, either through the `ANTHROPIC_BEDROCK_REGION` environment variable or through the `--bedrock-region` flag on a command. An older install needs an upgrade first.

Position in the credential order matters here, because `ant` stops at the first match. The Bedrock step sits near the end, ahead of only the active or default profile on disk. An exported `ANTHROPIC_API_KEY`, a named profile, or settings for Google Cloud, Claude Platform on AWS or Microsoft Foundry would be matched earlier. Claude Platform on AWS is its own step in that order, distinct from Bedrock.